The last open item on a launch checklist for a language-flashcard app is a tool option for its agent runs. The developer searches the agent-creation code for a true-or-false switch, since the web tools there were turned off with `.enabled(false)`.

The option is async tools in Claude Managed Agents, and the Anthropic Rust SDK turns it on in the session's parameters. On `SessionCreateParams`, `.async_tools(...)` receives the value `BetaManagedAgentsSessionAsyncToolsParams::enabled()`, chained after `.build()`:

```rust
use anthropic::types::beta::sessions::{
    BetaManagedAgentsSessionAsyncToolsParams, SessionCreateParams,
};

let params = SessionCreateParams::builder()
    .agent(&agent_id)
    .environment_id(&environment_id)
    .build()
    .async_tools(BetaManagedAgentsSessionAsyncToolsParams::enabled());
let session = client.beta().sessions().create(params).await?;
```

`agent_id` and `environment_id` are the stored IDs of an agent and an environment that already exist. Session creation is a beta method under `client.beta()`, which supplies its own beta header, and of the cloud platform clients only `platforms::aws` and `platforms::google_cloud` offer it.